`/author-commerce-evals` builds an eval suite for a commerce agent. It is one of four commands in the Claude Code plugin of Claude for commerce, the open-source blueprint for shopping and merchant agents on Claude.

```
/author-commerce-evals
```

The suite it produces has three parts: a runner, the first cases written against your own catalog, and a replay gate for CI (continuous integration).